Code that reads a Claude workspace's rate limits with inherited values included never has to choose between two rows for the same limiter type. Each type shows up exactly once per group: the workspace's stored override if there is one, the organization's number if not. The set of types is whatever the organization has a value for on the group, plus whatever the workspace overrides, so a single entry may blend both kinds. That describes the `limits[]` array from the Rate Limits API endpoint `/v1/organizations/workspaces/{workspace_id}/rate_limits` (Admin API) when called with `include_inherited=true`.